A startup engineer plans to rewrite an old reporting tool in a newer technology. The new toolchain prints a version number on her machine, but she doesn't yet know whether it can fetch packages and run tests there. When a target stack is passed to the `modernize-preflight` command of Anthropic's code-modernization plugin, the command tells Claude to prove it with a throwaway project, not a version string.

Claude works in a scratch directory outside `legacy/$system`, the folder holding the old code:

```
mktemp -d
```

There it creates the smallest project the stack allows, restores it, builds it, and runs one passing test with the stack's real package manager and test framework. Then it deletes the project. A target that cannot build in this environment is a finding in the readiness report.